**Q: My Claude Desktop capture test isn't showing what I expected. On one machine the `tool_input` line is missing, and on another nothing got logged at all. Same problem?**

These are two different cases. The check for Claude Desktop on third-party (3P) searches your collector's stored log files for a test prompt, where a `prompt` line means `userPrompts` is on and a `tool_input` line means `toolDetails` is on.

On the first machine, if you did set `toolDetails` and its line is missing, check `otlpContentCapture`, the key that lists the content categories. Restart Claude Desktop and run the check again.

On the second machine, where the files gained no records, check `otlpEndpoint`, the address of your OpenTelemetry Collector, and read the collector's own log.